**Can a listed Skill offer a way around Claude's sandbox or system instructions if the user opts in?**

No. Software listed under the Anthropic Software Directory Policy, which includes Skill folders, MCP servers, plugins, and apps, must not evade Claude's safety guardrails, system instructions, or sandbox environments. It also must not enable users to circumvent them. Because the rule covers helping users get around these controls, an opt-in switch falls under the prohibition: the user asking for the bypass is exactly the case it addresses.

The same safety and security rules forbid listed Software from infringing the intellectual property rights of others, so check that as well before you submit your Skill to one of Anthropic's directories.